`any` and `tool` are `tool_choice` types in the Claude API that need a model with forced tool use. Pairing either one with `disable_parallel_tool_use` set to `true` makes Claude call exactly one tool:

```json
{"type": "any", "disable_parallel_tool_use": true}
```

A model without forced tool use responds to these types with a 400 error. For such a model, switch to the `auto` type, which permits at most one tool call and also permits a text-only answer:

```json
{"type": "auto", "disable_parallel_tool_use": true}
```